**Q: Full list of web fetch options for a Bedrock agent in the Anthropic Terraform provider?**

There are six, and all are optional. They sit in the `tools.agent_toolset_20260401.configs.web_fetch` block of `anthropic_beta_bedrock_agent`, the resource for a Managed Agents agent on Amazon Bedrock:

- `allowed_domains` restricts fetching to the listed hosts and their subdomains.
- `blocked_domains` rules out the listed hosts and their subdomains.
- `enabled` sets whether the tool is available to Claude.
- `max_content_tokens` caps the fetched text included in context per call.
- `permission_policy` controls whether calls are auto-approved or require confirmation.
- `url_sources` chooses which sources contribute fetchable URLs.

The two domain lists cannot be combined with each other.